Support for signing in with Claude launched in beta on Claude Platform on December 16, 2026. It allowed your users to use their Claude account in two situations, signing up and signing in. The entry point could be any of three surfaces that you build: a connector, an app, or a website.